"Beta" is the current status of the Anthropic Rust SDK, the async, typed library for calling the Claude API from Rust. The status comes with a specific warning about versions: until the SDK reaches version 1.0, a minor release can include breaking changes. Code that builds against one pre-1.0 minor version of the `anthropic` crate may therefore need edits after moving to the next one.